`CLAUDE.md` levels in the Claude Agent SDK are additive. When a project file and a user file both exist and both are loaded, the agent sees the two together. No hard precedence rule ranks one level over another, so the result of a conflict depends on how Claude interprets the competing instructions. Two remedies exist: write rules that do not conflict, or state the precedence in the more specific file with a line such as "These project instructions override any conflicting user-level defaults".